# Worked Example: Reading a Sample CLAUDE.md

CLAUDE.md is a file that supplies Claude Code with project-specific context. Anthropic's guide to these files includes a sample written in Markdown for an imaginary API project. Its headings are Project Context, About This Project, Key Directories, Standards, Common Commands and Notes. Three of those parts are shown here:

````
## Key Directories

- `app/models/` - database models
- `app/api/` - route handlers
- `app/core/` - configuration and utilities

## Standards

- Type hints required on all functions
- pytest for testing (fixtures in `tests/conftest.py`)
- PEP 8 with 100 character lines

## Common Commands
```bash
uvicorn app.main:app --reload  # dev server
pytest tests/ -v               # run tests
```
````

Key Directories illustrates what the guide calls giving Claude a map. A full map consists of a project summary, a high-level directory structure such as a simple tree output, the main dependencies, the architectural patterns in use (domain-driven design, microservices or specific frameworks) and any non-standard organizational choices. Claude relies on it to decide where to find code and where to make changes.

Standards and Common Commands cover code style guidelines, testing instructions and common bash commands. A file can also record core utilities, repository conventions, developer environment setup and project-specific warnings.

These headings are one possible arrangement, since CLAUDE.md has no required format. The guide recommends a concise, human-readable file, treated as documentation that people and Claude both need to grasp quickly.

A team adapting the sample has the guide's test for new entries: each should solve a real problem the team has encountered, not a theoretical concern about what Claude might need. The purposes the file serves are providing architectural context, establishing workflows and connecting Claude to development tools.